**freee plugin: products named in its Claude marketplace listing**

The freee plugin's listing in the Claude marketplace names the covered products twice, once per language. In English, freee's "full product suite" is given as Accounting, HR, Invoicing, Sales and Project Management. The Japanese description names seven products among those that can be connected to Claude: freee会計, 人事労務, 請求書, 工数管理, 販売, IT管理 and サイン. It follows them with など ("and others"), so the Japanese list is presented as a set of examples.